Planning to clean up certificates on a Claude Enterprise MCP tunnel? Look at the release number first. If it is lower than 3.0.0, leave every certificate in place for now and ask your Anthropic account team for the certificate authority (CA) fingerprint. On such a release the account team supplies that value, and no certificate is to be revoked until they have given it to you.